**My API wrapper returns a `String`. Now what?**

*Java, Claude tool runner. I have a `weatherService` object whose method gives back a plain string. Can the tool call it and return that value as is?*

It can call the object, but the string needs a wrapper. In the Java SDK's beta tool runner, a `BetaRunnableTool` function returns a `BetaToolResultBlockParam.Content`, and `BetaToolResultBlockParam.Content.ofString()` turns text into that type. Reaching your service takes no special wiring, because the function is a lambda and can use objects your application has already created, such as a database client or an API wrapper.

```java
WeatherService weatherService = new WeatherService();

BetaRunnableTool getWeather = BetaRunnableTool.of(
    GetWeather.class,
    input -> BetaToolResultBlockParam.Content.ofString(
        weatherService.currentWeather(input.location, input.unit)));
```

Here `GetWeather` is the tool's input class, with public `location` and `unit` fields.